**Q: I'm new to this. My MCP server only serves public data, though it calls an upstream API that needs a key. A colleague said I can list it in the Claude connector directory with no auth at all. Did I hear that correctly?**

You did. The `build-mcp-app` skill's directory checklist, in the `mcp-server-dev` plugin of anthropics/claude-plugins-official, says that the auth setting `none`, also called authless, is valid for public-data servers. The upstream key is handled on your side: the server itself holds any upstream API keys. The other accepted option for a directory submission is OAuth (DCR or CIMD). Once your authless endpoint is public, the checklist directs you to the skill's `abuse-protection.md` reference file, which gives guidance on rate limits and IP tiering.